Ahead of a client pitch, a retail consultancy needs a discounted cash flow (DCF) spreadsheet for Costco. The firm's developer has an agent session open and the partner's criteria in a Markdown string, and wants to allow up to five rounds of grading.

An outcome in Claude Managed Agents (beta) fits: the agent builds the file, a separate grader scores it against the rubric, and the agent revises. With the Python SDK, one event sent to the existing session sets it up:

```python
client.beta.sessions.events.send(
    session_id=session.id,
    events=[{
        "type": "user.define_outcome",
        "description": "Build a DCF model for Costco in .xlsx",
        "rubric": {"type": "text", "content": RUBRIC_MD},
        "max_iterations": 5,
    }],
)
```

`RUBRIC_MD` holds the partner's criteria. Setting `max_iterations` to 5 raises the cap from its default of 3 and stays under the maximum of 20. The agent starts on receipt, so no `user.message` follows.